Four pull requests are waiting on a release manager's desk, and he needs to tell reviewers which ones can merge today and which must wait for the others.

The project-artifact skill, a Claude Code plugin skill in anthropics/claude-plugins-official that builds project status pages, answers this by numbering each PR as X.Y. The X value goes up when a PR is blocked on the previous stage. The Y value distinguishes PRs that can land in parallel within one stage. On his page, `1.1` and `1.2` can go in alongside `1.0`, while `2.0` needs all of stage 1 merged first.

The skill tells Claude not to draw a DAG (a directed graph of which PR depends on which), because the numbers already carry the dependency order.